The developer portal at claude.ai/directory/manage handles the whole life of a listing in Anthropic's directory, the catalog of plugins and connectors inside Claude. In the portal, a developer submits a plugin bundle or MCP connector, follows the status of each submission, publishes new versions, and sees usage. Changing a listing and delisting it are done there as well.